**Troubleshooting: request fields are missing after adding `user_profile_id` in TypeScript on `bedrock-runtime`**

**Symptom.** A service calls Claude on Amazon Bedrock (`bedrock-runtime`) with an earlier version of the TypeScript SDK. To attribute requests to end customers, a developer passed a user profile ID through the `body` option with this content, and the other request fields were no longer sent:

```json
{"user_profile_id": "uprof_011CZkZCu8hGbp5mYRQgUmz9"}
```

**Cause.** Earlier SDK versions on `bedrock-runtime` need the ID added to the body by hand, and `body` is the right TypeScript option for it. That option replaces the entire body instead of adding to it. C# behaves the same way with `MessageCreateParams.FromRawUnchecked()`.

**Fix.** Supply every field of the request together with the ID:

```json
{
  "model": "<your model ID>",
  "max_tokens": 1024,
  "messages": [{"role": "user", "content": "Hello, Claude"}],
  "user_profile_id": "uprof_011CZkZCu8hGbp5mYRQgUmz9"
}
```

Keep the original fields unchanged. The SDK reads `model` from the body to build the URL, and for a streaming call it also reads `stream: true`, so a streaming request must retain that field.

**Other languages.** The options are `extra_body` in Python, `request_options: {extra_body: {...}}` in Ruby, `extraBodyParams` in PHP, `.putAdditionalBodyProperty()` in Java, `option.WithJSONSet()` in Go, and `.extra_field()` in Rust.

**A fix to avoid.** Moving the ID to the `anthropic-user-profile-id` header doesn't help, because Amazon Bedrock ignores it and the request goes unattributed. That header is correct on Claude Platform on AWS and on Claude Models on Google Cloud (Anthropic managed), where the SDK's user profile argument sets it.